Three connections are required and one is optional when a Claude organization Owner equips @Claude for on-call work in Slack. Metrics source, log store and code host make up the required three, while the pager can be left out. Because Claude reads its playbooks from the kit's repository, that repo must be included under the code host. Read-only credentials are advised everywhere at the start. These are the On-Call Kit's requirements for Claude Tag's access bundle, the identity's own set of service-account credentials.